**Q: Starting an MCP client in TypeScript from an empty folder. Commands?**

For a Model Context Protocol (MCP) client built on the TypeScript MCP SDK 2.0.0 or higher, with Node.js 24 or higher, run this on macOS or Linux:

```bash
mkdir mcp-client-typescript
cd mcp-client-typescript
npm init -y
npm install @anthropic-ai/sdk @modelcontextprotocol/client dotenv
npm install -D @types/node typescript
touch index.ts
```

The first install adds the three dependencies: the Anthropic SDK for calling Claude, the MCP client package for talking to servers, and `dotenv` for loading environment variables from `.env`. The second adds the Node.js types and the TypeScript compiler as dev dependencies. Your code goes in `index.ts`.

In Windows PowerShell the `npm` commands are identical. Create the directory with `md mcp-client-typescript` and the file with `new-item index.ts`.